# Readiness checklist before sending file content to your verdict server

Use this list before turning on **Send file content** for file checks (beta) in Inference hooks, the Claude Enterprise feature that holds requests for a verdict from your AI security server.

- [ ] **The server accepts the full request size.** A server that refuses large bodies answers with HTTP `413`, and Inference hooks treat that status as a failure. Enough large uploads in succession can trip the circuit breaker, which stops enforcement.
- [ ] **A fallback limit is chosen if it can't.** Lower **Largest file size (MB)** until file frames stay below what the server will take.
- [ ] **Teams outside file handling know the risk.** There is one breaker for failed prompt, tool call and file checks. After a trip caused by uploads, prompts as well as files fail or go uninspected, depending on your **Failure handling** setting.
- [ ] **The server can answer a prompt.** Starting 3 minutes after a trip, Anthropic tests for recovery with a background request, at most about once per minute, and keeps trying until it gets a valid verdict, as long as your Inference hooks settings stay unchanged. That test is a prompt with no user behind it, so even a server built only for files has to reply to it.
- [ ] **Your own records hold the file details you want.** The Activity Feed entry for a denied file, or for a file that proceeded because no verdict could be obtained, notes that a file was involved and contains no other file data. Denial records include identifiers that let you join them to the matching record in your system.